A freelance bookkeeper finds a duplicate supplier, a bill entered twice and a test customer left over in a client's accounts. Before connecting Claude, he wants to know exactly what it could remove. The client uses Rillet, and the Rillet plugin's listing in the Claude marketplace names ten deletion tools, which are actions Claude can call in the books:

- `delete_a_bill`
- `delete_a_bill_payment`
- `delete_a_charge`
- `delete_a_contract`
- `delete_a_credit_memo`
- `delete_a_customer`
- `delete_a_product`
- `delete_a_reimbursement`
- `delete_a_usage_record`
- `delete_a_vendor`

His three cleanup jobs correspond to `delete_a_vendor`, `delete_a_bill` and `delete_a_customer`. The plugin gives Claude read and write access to the Rillet general ledger, so its listed actions cover removing these kinds of records as well as creating them.